**Getting Claude to use a service added mid-thread**

Naming the service in your message is what brings newly granted access into an ongoing Slack thread. Waiting for Claude to mention it will not help, since no message appears in an existing thread to say that something new is available. The access itself is already usable once the admin has added it. This is how Claude Tag handles a connector, its link to an outside system, that arrives after the thread has started.